**Flags and one-sentence notes in Claude's budget scenario chart**

Claude's interactive budget scenario chart, drawn in chat as stacked bars side by side, has two aids for reading it. Categories that drop get flagged, so a cut to programs, for example, is visible before anything is clicked. Clicking any scenario opens a one-sentence note below the chart, and that note translates the numbers into what they would actually mean for operations.